**Somebody on my team keeps tweaking our agent. Is there a way to see its history of changes?**

List the agent's versions. Claude Managed Agents (beta) generates a new version each time an update changes the configuration, and the list versions operation returns the full history so you can follow how the agent evolved. The results come back paginated, but the SDK can fetch every page for you. In Python, iterating over the result is enough:

```python
for version in client.beta.agents.versions.list(agent.id):
    print(f"Version {version.version}: {version.updated_at.isoformat()}")
```

Each line printed shows a version number and its `updated_at` timestamp. Updates that changed nothing add no entries, because they don't create a version.